**My Inference hooks handler picks a rule by `model` and groups by `session_id`. Both are always populated, right?**

Neither is guaranteed. In the Inference hooks prompt frame, the JSON body sent to your AI security server before inference, three fields are typed as string or null:

- `tenant_id`: an opaque identifier for the organization that the request belongs to.
- `session_id`: an opaque conversation identifier, when one exists.
- `model`: the public model identifier, such as `"claude-sonnet-4-5"`, when available.

Handle null for each. Don't parse `session_id`, and note that for Claude Code it is a best-effort value asserted by the client. Inference hooks are available only to Claude Enterprise organizations.